For a trade-show demo, a landscaping-software vendor exports a long garden-design chat from production and resumes it with a sales partner's unrelated account. The visible messages arrive intact, but the reasoning Claude Sonnet 5.6 did in earlier turns is gone.

That reasoning lives in thinking blocks, and two conditions decide whether they survive. The first is the account: Claude Sonnet 5.6's thinking blocks work only in the account that produced them or in a linked account, and the API drops them anywhere else. The second is the model: when a conversation moves away from Claude Sonnet 5.6, reasoning carries over only to Claude Opus 5.6, and the API drops the blocks for every other model.

The fix is to replay each stored conversation through its original account. Running the demo on Claude Sonnet 5.6 or Claude Opus 5.6 satisfies the model condition.